**Q: What counts as "saturation" when asset-comps is listing competitors?**

The asset-comps skill (Anthropic's anthropics/life-sciences repository) sets three conditions for its enumeration phase.

First, multiple strategies have been tried: trial registry search by indication, paged through all results; ChEMBL target and drug search for the subject drug's target and related pathway targets; web searches for competitive landscape overviews and treatment guidelines; and sponsor searches for known players.

Second, cross-validation searches such as "[indication] competitive landscape [current year]" and "[target] pipeline" return no new names.

Third, the list spans the full landscape: same-target drugs, standard-of-care and adjacent-mechanism drugs, Phase I/II/III pipeline, withdrawn, discontinued or failed programs, programs run or approved only outside the US, and programs from private companies and academic sponsors.